`MERCHANT_REQUIRE_HOST_APPROVAL` is an environment variable in the examples of Anthropic's anthropics/commerce-agents repository, read in `demo_common/host.py`. It controls how a person approves a change that the merchant agent has staged. The default is `1`, which requires the preview card's button to apply the change. A value of `0` lets an approval typed in chat apply it:

```bash
MERCHANT_REQUIRE_HOST_APPROVAL=0
```